A service definition that Owen wrote months ago stopped working after he updated Claude Code. The process exits with code 1 and complains about one flag in the startup line.

That line passes `--no-sandbox` to `claude remote-control`, the command that starts the Remote Control server. The `--sandbox` and `--no-sandbox` flags had no effect on that command and were removed from it in Claude Code v2.1.300, so commands written for earlier versions can still carry one. Passing either after `remote-control` stops the server from starting:

```text
Error: --no-sandbox is not supported by claude remote-control. The flag had no effect and was removed. Remove it from the command.
```

The other flag produces `--sandbox is not supported by claude remote-control`. Owen deletes the flag from the service definition, checks his scripts for either flag, and starts the server again.